**Logging every built-in and MCP tool call without duplicate code**

An agent on Claude Managed Agents (beta) may use its built-in toolset in one step and an MCP server's tool in the next. A Ruby stream loop wants the same two facts either way: which tool it is, from `event.name`, and whether it is waiting for approval, from `event.evaluated_permission`. Since the handling is shared, Ruby's `|` can join `:"agent.tool_use"` and `:"agent.mcp_tool_use"` in one `in` clause.

```ruby
stream.each do |event|
  case event.type
  in :"agent.tool_use" | :"agent.mcp_tool_use"
    waiting = event.evaluated_permission == :ask
    puts "#{event.name} (needs approval: #{waiting})"
  else
  end
end
```